**I counted 40 failed-check events from Claude Desktop SSH sessions. Is that 40 sessions, and how do I find which servers they're on?**

It may be fewer than 40, because one session can send an event more than once. Both `desktop_ssh_sandbox_check_failed` and `desktop_ssh_policy_check_failed` include `session_id`, which is Claude Desktop's ID for the session, so count distinct values of that attribute. Finding the server takes a person: neither event names the host. Use the user attribution attributes on the event to identify the user, then ask that user which host the session ran on.